# Annotated request: what adding `thread` to a Claude Messages API call brings with it

A request to `/v1/messages` becomes a message thread request when it gains one body parameter and one beta header. A message thread is a short-lived, server-side copy of a conversation that later requests continue by `id`. These are the two additions on a first turn:

```text
Beta header value:  message-threads-2026-08-12
Body parameter:     "thread": {"type": "create"}
```

**Note 1, the header.** Message threads are in beta, so the value `message-threads-2026-08-12` is required on requests that use them. Beta headers exist to give early access: they unlock experimental features and new model capabilities that are not yet part of the standard API.

**Note 2, the model.** Picking a different model does not remove the need for the header. The feature has beta status on each model that supports it, whether the request names `claude-sonnet-5-5`, `claude-opus-4-8` or `claude-fable-5-2`.

**Note 3, the parameter.** `"type": "create"` stores the conversation, including Claude's reply, under the response `id`. The first request still carries the full conversation, `system` and `tools`. A later turn leaves out `system` and `tools`, sends only the new messages, and uses this form along with the same beta header:

```text
"thread": {"type": "continue", "previous_message_id": "<previous id>"}
```

**Note 4, the data terms.** The presence of `thread` also determines which data handling terms apply. The terms for message threads name exactly one endpoint: `/v1/messages` with `thread`. Under them, the request is not eligible for zero data retention and not eligible under HIPAA.